**Q: What was Dispatch, and where did it fit in the Claude timeline?**

Dispatch was a feature that let you hold one continuous conversation with Claude from either your phone or your desktop. You could assign Claude a task on the phone, turn your attention to something else, and later open the finished work on your computer. Anthropic released it as a Claude Cowork feature the week before it announced computer use, the screen-control capability in Claude Cowork and Claude Code. By the time of that announcement, Dispatch was also available in Claude Code. It was later retired in Claude Cowork, according to an Anthropic update dated December 11, 2026.